The spend limit hierarchy is how Claude Enterprise's Spend Limits API determines the limit that applies to a member, called the effective spend limit. Limits can be configured at several scope levels, and the effective one is resolved from them. A per-user override, when present, is the member's limit. Without one, the member inherits a limit configured for their group (only in organizations that use group-based limits), for their seat tier, or for the organization as its default.